A veteran second-grade teacher hears that an AI reading tutor is coming to his school and wonders whether the people who build it see his job as something to automate away.

Ran Liu, Chief AI Scientist at Amira, has stated a view on this. Amira Learning makes the AI reading tutor Amira, which uses Claude to power comprehension features. According to Anthropic's case study, Liu envisions AI supporting educators rather than replacing human teaching. Liu said: "We need to work closely with teachers, administrators, and literacy coaches – the people who are closest to the students. AI should assist teachers, and teachers' needs should drive the use cases of AI." The statement describes Liu's vision for AI in education, and it gives closeness to students as the reason those three groups should be involved.